**Q: Our logs show `available_on_other_model` on a Claude response that was refused. We have Resumable Messages enabled. What is that value telling us?**

It is one of the types of `stop_details.resumption`, and it can appear at a refusal. Resumable Messages, a beta feature of the Claude Messages API (beta header `resumption-2026-10-08`), lets another model take over a refused turn as a fallback.

Keep it separate from the other types in your code. `available` comes with a token and means you can resume, and `unavailable` is a further type. More types can be added, so your ordinary resume path should test for `available`.

When `stop_reason` is `refusal`, don't run that response's tool calls. The procedure for handing the turn to another model is on the refusals and fallback page: https://platform.claude.com/docs/en/build-with-claude/resumption-refusals